**How to give throttling and overload separate handling in Python**

Suppose a Python application built on the Claude API should slow its own request rate when it is rate limited, but show a "service busy" notice when the API is overloaded. Both failures can be told apart by name.

1. Wrap the call and catch `anthropic.APIStatusError`, the Python base class for non-2xx HTTP responses. All of its subclasses have a `.type` property holding the API's error type string, so no status numbers are needed.
2. Compare `e.type` with `"rate_limit_error"`, then with `"overloaded_error"`.
3. Add branches for any other types the application treats specially, and end with a fallback.

```python
try:
    msg = client.messages.create(...)
except anthropic.APIStatusError as e:
    if e.type == "rate_limit_error":
        ...  # handle rate limiting
    elif e.type == "overloaded_error":
        ...  # handle overload
    elif e.type == "billing_error":
        ...  # payment problem, do not retry
    else:
        print(e.status_code, e.message)
except anthropic.APIConnectionError as e:
    ...  # network failure before a response
```

The `"billing_error"` branch corresponds to HTTP 402. Values such as `"invalid_request_error"` and `"authentication_error"` land in the `else` here, and each can be given a branch of its own in the same way.

Three details affect the result. An `except anthropic.RateLimitError` clause placed above this one takes the 429 responses first, so the `"rate_limit_error"` comparison would not see them. A `"rate_limit_error"` is retryable except when the 429 comes from a monthly spend cap. `anthropic.APIConnectionError` needs its own clause because a network failure happens before any HTTP response arrives.